**First time using prompt caching. If I cache a 200,000-token prompt on Claude Fable 5, is storing it free?**

Writing to the cache is billed, and at a higher rate than ordinary input. For 200,000 tokens (0.2 MTok, where MTok is a million tokens) on Claude Fable 5:

| Operation | Rate | Cost |
| :---- | :---- | :---- |
| Base input | $10 / MTok | $2.00 |
| 5-minute cache write | $12.50 / MTok | $2.50 |
| 1-hour cache write | $20 / MTok | $4.00 |
| Cache read | $1 / MTok | $0.20 |

The saving comes from reads, which cost $0.20 instead of $2.00 here. These rates are specific to Claude Fable 5, and cache read pricing differs by model.